**Q: We don't use HubSpot. Is the growth-pulse skill in Anthropic's Small Business plugin still any use to us?**

Yes, with one trade-off. Growth-pulse, a skill in the Small Business plugin in the GitHub repository anthropics/knowledge-work-plugins, treats HubSpot as its spine for the sales funnel. Without HubSpot, funnel conversion is unavailable, and the pulse (the growth brief the skill produces) leans on revenue trend instead.

There is a fallback. A deal export from a CRM, saved as a CSV file, gives the same funnel views, so an owner who can export deals and upload the file gets the funnel part of the pulse back.